**`/voice tap`**

`/voice tap` is the Claude Code CLI command that enables voice dictation in tap mode, where one keypress starts a recording and another ends it.

```
/voice tap
```

Once it is on, tap `Space` while the prompt input is empty to start recording. The footer shows `● REC · tap to send` for as long as the recording runs. Tap `Space` again to stop. `Space` is the default dictation key, and dictation needs a Claude.ai account and a local microphone.